**`max_items` in `anthropic_skills`**

`max_items` is an optional Number argument of the `anthropic_skills` data source in the Anthropic Terraform provider (`anthropics/anthropic`, public beta). Its value is the maximum number of items that the data source fetches into its `items` list. Leaving it unset fetches all items, and setting it to 0 has the same effect, so 0 does not produce an empty list. The block below fetches at most 25 skills.

```hcl
data "anthropic_skills" "limited" {
  max_items = 25
}
```